Two scripts in the anthropics/claude-agent-sdk-python repository must be kept in place manually: `.github/scripts/run-e2e-firewalled-macos.sh` and `.github/scripts/run-e2e-firewalled-windows.ps1`, which run the e2e tests behind the OS firewall. The automated check ignores the macOS and Windows steps that use them. What it does confirm for the `test-e2e` matrix is that `ubuntu-24.04-firewall` is the sole Linux entry. That limited coverage belongs to the repository's workflow hardening check.